`claude plugin install` and `/plugin` were changed in Claude Code 2.1.323 (November 12, 2026) to show a warning instead of success when a plugin's install command writes to stderr. The same version made installs stricter about git submodules: marketplace and plugin installs were changed to fail when a submodule isn't on the commit that its repository records.